The Claude Cowork built-in browser, Claude's own browser in the Claude Desktop app, can be turned on for an Enterprise organization by an Owner or Primary Owner. On Enterprise plans, doing so sends no automatic notification to users. Admins who want people to know that the browser is available may want to announce it through the organization's internal channels.